The Aptus.AI - NextOS plugin, listed in the Claude marketplace, takes questions in natural language and handles three kinds of legal lookup. Given a named law, regulation or supervisory document, it finds what that text provides on the user's point. Given the citation of a court ruling, it finds what the ruling holds. Given a description of a question, it identifies which legislation and case law bear on it.